Both `web_search` and `web_fetch` belong to the Claude Managed Agents toolset `agent_toolset_20260401`, and each is controlled by the `enabled` value in its `configs` entry. Set that value to true only when the agent's job, as described, needs the web. A general-purpose or open-ended job does not qualify, and both tools stay off for it. When building such an agent for someone else, tell them how to switch web access on. In Ruby, the off state looks like this:

```ruby
configs: [
  {name: "web_fetch", enabled: false},
  {name: "web_search", enabled: false}
]
```